A data engineer, Kwame, asked Claude in his team's channel to pull figures from Google Cloud and got back `injection failed` with HTTP 502, with no hint of what had gone wrong.

His organization connects Google Cloud through Claude Tag's federated agent access. In that setup the error means that Google's token exchange rejected Claude's identity token, or that the service account impersonation following it was refused. The message never names the failing check, so Kwame has three possible causes to separate:

* The workload identity pool's provider, or its attribute condition, doesn't accept the token.
* The federated identity can't act as the service account named in the connection.
* A VPC Service Controls perimeter refused the request.

Google can record the reason in Cloud Audit Logs, which is the place to begin.